**Precision and recall in Claude Opus 5 code review**

Code review by Claude Opus 5 scores high on both recall and precision. On the recall side, each pass turns up real bugs at a high rate. On the precision side, the additional findings are mostly real issues and not false positives. This accuracy holds when the effort setting, which controls how much the model thinks, is lowered. A workflow can use that property by running a fast pass at review time and a more thorough pass later.